**Q: When I hit enter in Claude Code, is it just my typed message that goes to the model?**

Your message is only one part of what gets sent. Lydia Hallie's July 7, 2026 article on claude.com describes what happens when you press enter: Claude Code assembles your message together with the system prompt, the tool definitions, your CLAUDE.md, the conversation history, and any files in context. All of that goes out as one request to the API. Once it reaches the server, the combined text is tokenized, meaning split into pieces that are mapped to integers, before it reaches the model.